Rafael, a data analyst, has a single set of AWS credentials on a remote Linux box, stored as the `default` profile in `~/.aws`. His company's Claude Desktop on 3P configuration names no AWS profile, so he expects a Code session over SSH to pick those credentials up.

It will not do so from that folder. When `inferenceBedrockProfile` (the key naming the AWS profile for inference credentials) is unset, Code sessions over SSH use the `default` profile, but never from `~/.aws`. With that folder, a launcher is needed.

His administrator can supply a launcher, or set `inferenceBedrockAwsDir` ("AWS config directory") to another folder inside the home folder. SSH sessions read the AWS files from the same folder under the user's home folder on the host, so Rafael would put his `default` profile there, as regular files in a folder of their own.